`budget_tokens` needs a first value before it can be tuned, and task complexity supplies one. For short tasks, begin near 1,024 tokens, which is also the minimum that extended thinking allows. For complex tasks, begin at 16,000 or above, keeping the number under `max_tokens`. Then revise based on your results. The Claude Messages API response reports the thinking that Claude used in `usage.output_tokens_details.thinking_tokens`. Extended thinking is deprecated and unsupported on Claude 4.7 and later models.